**How should I classify tool results in my logs?**

*I'm adding async tools to an agent on the Claude Messages API. Would a single "type" column cover the kinds of `tool_result`?*

Two columns fit better, because results differ in two ways. One is timing: the first result sits in the `user` message right after the call, and any later result for that call is a late result. The other is effect: a running result has `status: "running"` and leaves the call open, while any other `tool_result` is a final result and ends it.

The labels combine. "Started job 12" with `status: "running"` is both first and running. The test outcome sent minutes afterward without that status is late and final. A late result that is running is called a progress update. Async tools need Claude Opus 4.8 or a newer model.